A newly created organization webhook endpoint and an existing one come back as two different Rust types. Reading an endpoint with `GET /v1/organizations/webhooks/{webhook_endpoint_id}`, or changing it with `POST` on the same path, produces `BetaOrganizationWebhookEndpoint`. Creating one with `POST /v1/organizations/webhooks` produces `BetaNewOrganizationWebhookEndpoint` instead. In the Anthropic Rust SDK, these beta calls are `retrieve(WebhookRetrieveParams)`, `update(WebhookUpdateParams)` and `create(WebhookCreateParams)` on `client.beta().organization().webhooks()`.

```rust
// params: WebhookUpdateParams
client.beta().organization().webhooks().update(params).await
// returns BetaOrganizationWebhookEndpoint
```